# Glossary for accumulating event deltas

These terms belong to event deltas in Claude Managed Agents (beta, header `managed-agents-2026-04-01`), the feature that shows an agent's text while it is still being generated.

**Buffered event.** The complete `agent.message`, emitted once the model request that produced it has finished. It overrides any preview.

**Index.** The position of the content block that a fragment extends, sent as `delta.index`. C# and Go spell it `Index`. Every SDK accumulator helper tracks it.

**Event ID.** The value that ties a preview to its buffered event, spelled `ID` in C# and Go. It is identical across the three event types, yet Python exposes it in three places:

| Event type | Attribute holding the ID |
| --- | --- |
| `event_start` | `event.event.id` |
| `event_delta` | `event.event_id` |
| `agent.message` | `event.id` |

On `event_start`, the neighboring attribute `event.event.type` gives the type of the announced event.

**Accumulator helper.** SDK code that merges fragments into a running preview. The versions for Go, Java, Ruby and C# key each preview by event ID as well as tracking the index. Those for Python, TypeScript and PHP stop at the index.

**Preview map.** The lookup from event ID to preview that application code must keep in Python, TypeScript and PHP, folding each delta into the entry with the matching ID. A Python declaration reads:

```python
previews: dict[str, BetaManagedAgentsAgentMessageEvent] = {}
```

**Snapshot.** The `agent.message`-shaped value that Python's `accumulate_managed_agents_event` builds from `event_start` and `event_delta` events. The function receives the previous snapshot, or `None`, followed by the event. For starts and deltas, test the return value before saving it:

```python
snapshot = accumulate_managed_agents_event(None, event)
if snapshot is not None:
    previews[event.event.id] = snapshot
```